**Our firm has already set up fine-grained privacy settings for its Meridian data. My understanding is that those still hold when someone reaches the data through Claude with the Meridian AI plugin. Is that right?**

Yes, that matches what the Meridian AI listing in the Claude marketplace states. Its wording is: "Your firm’s data security and granular privacy settings remain intact." The statement sits alongside the plugin's main pitch, which is accessing Meridian data directly from Claude and querying deal history, IC decisions, relationships, documents and reports. Treat it as the listing's own claim: it names two things as staying in place when Meridian data is accessed from Claude, the firm's data security and its granular privacy settings.